**Three Vaadin Skills for appearance, compared**

The Vaadin Skills plugin in the Claude marketplace offers skills and tools for building high-quality Vaadin 25 applications with Java/Flow. Its coverage spans theming, visual design, form layout, browserless UI testing, and review of code for workarounds where a Vaadin API already exists. The first three areas all concern how an application looks, and each has a skill of its own.

| Skill | What it does | What it starts from |
|---|---|---|
| `aura-theme` | Generates and customizes CSS configurations for the Vaadin Aura theme | A request for a new theme, different colors or different typography |
| `vaadin-form-layout` | Builds the visual structure and layout of a form, entity editor or data-entry view | A spec, such as a Figma URL, screenshot, text or prompt |
| `vaadin-frontend-design` | Guides the agent toward distinctive, polished Vaadin 25 interfaces | A request such as "make it look good" |

The output of `aura-theme` is theme CSS. Besides new themes, colors and typography, it is intended for adjusting visual styles and for customizing a design system.

With `vaadin-form-layout`, the unit of work is a view in Vaadin Flow (Java) where data is entered or edited. Any spec source is accepted, so a written description can serve as the input just as a Figma link or a screenshot can.

`vaadin-frontend-design` is described as guidance for the agent. Its stated aim is an interface that is visually distinctive and that goes beyond the styling of the default theme.